"Bundle" is Claude Tag's term for a named set of access, and it is attached to a Slack channel. A channel can need several, and each one is attached. Timing is part of the procedure for approving a channel: set up the channel with `enabled` set to `true` (`Enabled` in C# and Go), and attach the Bundles right after that. The channel's first Claude session then has its tools. The Claude Tag API used for this work is in beta and is open only to Claude Enterprise organizations.